Signing in to Claude Code with a Claude Console account automatically makes you a member of a dedicated workspace, and the first such sign-in in an organization causes Anthropic to create it. Traffic from Claude Code stays there, separate from the organization's other API workloads. An admin tidying the workspace list should know that archiving this one turns off Claude Code sign-in through Console billing for the whole organization. It is the Claude Code workspace.